Claude Mythos 5.1 uses adaptive thinking, the mode in which the model decides how much to think, and on this model it is always on. The effort parameter steers that thinking. On the Claude API, the default effort for Claude Mythos 5.1 is `high`, so that value applies whenever a request from a verified organization leaves the parameter unset.